**Why skills and memory appear on your host during a session**

Skills and memory stores found in your sandbox during a Claude Managed Agents (beta) session are session copies, since Anthropic stores both. They arrive because a process on your infrastructure claimed the session as a work item and downloaded them. That process goes on to execute locally whatever tool calls Claude requests from Anthropic's side, posting each result back. It is called the environment worker, and the queue it serves, where a newly created session is placed, is an environment of type `self_hosted`.